An aquarium's exhibit-sign writer used one legacy workspace key, which works only in the workspace where it was created. Now the same Python service must serve both the education team's workspace and the events team's workspace.

Normally a personal or service account key that replaces a workspace key is scoped to the old key's workspace. The exception is an integration that needs more than one workspace, as here. The new key is then scoped to the organization, and each Claude API request must name a workspace in the `anthropic-workspace-id` header:

```python
client = Anthropic()  # reads ANTHROPIC_API_KEY

message = client.messages.create(
    model="claude-opus-5-6",
    max_tokens=1024,
    messages=[{"role": "user", "content": "Write a sign for the jellyfish tank."}],
    extra_headers={"anthropic-workspace-id": "wrkspc_01AbCdEfGhJkLmNpQrStUvWx"},
)
```

Without the header, the API returns a 400 `invalid_request_error`. Workspace IDs appear in the **ID** column of the Workspaces page in the Claude Console.